**We maintain an MCP SDK. When a request times out on our side and the server never replied, which official error code should we raise?**

There is none. Model Context Protocol (MCP) specification version 2026-07-28 doesn't currently assign codes to errors that are purely local to an implementation, and a request timeout raised inside an SDK is such an error.

If you surface the timeout in a JSON-RPC-shaped structure, you should ensure that callers cannot mistake it for an error received from the peer, meaning the client or server at the other end.

Don't take an undefined number from `-32020` to `-32099`, since implementations MUST NOT emit undefined codes from that reserved sub-range. Future versions of the specification may define standard codes there for common local error conditions.